Effort tuning for latency on the Claude API follows three steps. Start at the model's default effort, which is medium for Opus 5.5. Step down until your eval shows accuracy slipping. Raise effort only when the accuracy gain justifies the extra wait. Effort sets how many tokens the model spends on thinking, text and tool calls, so lower levels finish sooner, but a lower level that passes the eval can still fail a harder request later.